Every Claude API usage tier comes with a pair of limit types. The first type, spend limits, sets the maximum monthly cost of API usage. The second type, rate limits, sets the maximum number of requests per minute (RPM) and tokens per minute (TPM). Both are attached to the tier that an organization is on, so knowing the tier means looking at a monthly cost figure and at per-minute traffic figures together.